**We'd like a "try a different approach" button, where someone experiments without wrecking the conversation they already have. My plan was to copy the JSONL file myself. Is there something built in for that?**

Yes, and you can skip the manual copy. The Claude Agent SDK for Python provides `fork_session()` (from `claude-agent-sdk` v0.1.51), the primitive behind exactly that kind of feature. Forking copies a session's transcript, the JSONL file storing the conversation, into a new file and remaps the message IDs to fresh ones. The original session is left untouched, so the user keeps their first thread and gains a second one to experiment in.

```python
from claude_agent_sdk import fork_session

fork = fork_session(source_id, directory=DEMO_DIR, title="Worktree CLI names (round 2)")
```

`source_id` is the session being branched, and `DEMO_DIR` is its project directory.